# Intuit Accountant Suite in Claude: An Overview

Intuit Accountant Suite is a connector listed in the Claude marketplace, which means it gives Claude a set of tools for working with an outside service. Its intended users are accounting and bookkeeping firms. The listing sums up its purpose in one line: "Categorize, reconcile, close and report on QuickBooks client books, built for accounting and bookkeeping firms."

Two things travel into Claude through the connector. The first is the firm's client books, and the second is the firm's permissions. The listing claims that bringing these into Claude lets a firm get routine work done faster and leaves it more capacity for advisory work.

The permissions matter because a firm works on more than one client's books. An accountant using Intuit Accountant Suite can move from one client to another within a single Claude conversation, and the same role-based access and control stays in force after each switch. Role-based access means that what a person can see and do depends on the role that person holds.

A further layer of control applies to Claude itself. The user decides which actions Claude may carry out on its own and which must wait for approval. Work that has been completed is captured in a full audit log, which gives the user a record of what was done. The listing introduces these controls with the sentence "You stay in control."